**Q: We're starting a new MCP server and planned to build on Dynamic Client Registration, since that's the standard way MCP clients get IDs. Still right?**

No, that plan is out of date. Dynamic Client Registration (RFC7591, which lets clients obtain OAuth client IDs without user interaction) is deprecated as of MCP protocol version 2026-07-28. New implementations should use Client ID Metadata Documents instead, where an HTTPS URL pointing to the client's JSON metadata acts as the client ID. Dynamic Client Registration is now meant for backwards compatibility or specific requirements, including authorization servers that do not support Client ID Metadata Documents. It stays in the specification for at least twelve months after that revision's release before it becomes eligible for removal.